AI Fluency for Scientists (beta), a Claude Academy course, is written for working scientists in the life sciences. That audience covers three kinds of work: bench, computational and clinical. The course has no prerequisite in AI, so a life scientist who has never worked with Claude or another AI tool can start with the first lesson.